To show managers what Claude Code contributes, an engineer at a food delivery app has been searching git history by hand and guessing which commits involved the tool.

The Claude Code Analytics API reports these counts directly in each daily record's `core_metrics` object:

```json
"core_metrics": {
  "num_sessions": 5,
  "lines_of_code": {"added": 1543, "removed": 892},
  "commits_by_claude_code": 12,
  "pull_requests_by_claude_code": 2
}
```

`num_sessions` counts distinct Claude Code sessions started by the actor, which is the user or API key on the record. `lines_of_code.added` and `lines_of_code.removed` total the lines Claude Code added and removed across all files. `commits_by_claude_code` counts git commits made through Claude Code's commit functionality, and `pull_requests_by_claude_code` counts pull requests made through its PR functionality, so his report should label them that way. One actor can have several records per day, which he adds together for daily totals.